`/fork` in Claude Code produces a background copy that is independent of the conversation it came from. Once the fork happens, nothing the copy does enters the original conversation on its own. One channel remains: in sessions where cross-session messaging is enabled, either session's Claude can explicitly message the other. The copy is managed from agent view, the research preview screen opened with `claude agents`.